Before a weekend esports tournament, the organizer's developer wants a quick inventory: which assistants have been defined for brackets and match recaps, and which runs have been started. So far the only record is old terminal scrollback.

Claude Managed Agents lists each kind of resource through a plain `GET` on its collection URL. Agents, the definitions that hold `model`, `system` and `tools`, are at `https://api.anthropic.com/v1/agents`. Sessions, the runs started from an agent, are at `https://api.anthropic.com/v1/sessions`. Both requests send the same four headers, one of them the Managed Agents beta header:

```bash
HEADERS=(
  -H "Content-Type: application/json"
  -H "x-api-key: $ANTHROPIC_API_KEY"
  -H "anthropic-version: 2026-10-21"
  -H "anthropic-beta: managed-agents-2026-04-01"
)

curl https://api.anthropic.com/v1/agents "${HEADERS[@]}"
curl https://api.anthropic.com/v1/sessions "${HEADERS[@]}"
```

The first cURL command answers the question about assistants, and the second answers the one about runs.